**Briefing: fitting the PR Review Toolkit into a development workflow**

*What it is.* The PR Review Toolkit, installed as `pr-review-toolkit`, is one of the plugins in Anthropic's `claude-plugins-official` repository. It supplies six agents that review comments, test coverage, error handling, type design, general code quality and simplification. Its license is MIT.

*Recommended order.* The plugin's README pairs each stage of work with an agent:

1. After writing code, the developer runs code-reviewer.
2. After fixing issues, silent-failure-hunter follows if error handling is involved.
3. Adding tests calls for pr-test-analyzer.
4. Documenting the code calls for comment-analyzer.
5. Once review passes, code-simplifier is run for polish.
6. The pull request (PR) is created at the end.

In this sequence every agent runs ahead of PR creation, and only the second step carries a condition on the kind of code that changed. Five of the six agents appear in it; type-design-analyzer is the one the list leaves out.

*Companion tools.* The README names two things the plugin works well with. One is build-validator, whose role is to run the build and tests before review. The other is project-specific agents: a team can combine the toolkit's agents with its own custom ones.